Claude can pass a message from one Claude Code conversation to another participant. The recipient might be one of your other Claude Code sessions or a teammate on an agent team. It might also be a subagent, an agent with its own context window, that Claude resumes by giving its agent ID or name. The built-in tool behind all three cases is `SendMessage`.